**Usage measurement during the move to the unified Claude experience**

The unified Claude experience combines chat and Claude Cowork in one conversation, and not every account has it yet. While accounts are moving over, usage may be measured slightly differently for those with the unified experience and those without it. Even accounts on the same plan can differ in whether they have it. It is available on Pro, Max, and Ultra plans, and on Team and Enterprise plans where **Chat and Cowork unified** is turned on.